**For browser automation with Claude, do I list each browser action as its own named tool?**

No, one entry covers them all. The Claude Messages API offers a browser toolset, declared as a single item in the `tools` array with `type: "browser_toolset_20260801"`. It carries no `name`, unlike custom, bash or code execution tools. That one entry declares the whole browser tool family:

```json
"tools": [
  { "type": "browser_toolset_20260801" }
]
```

To narrow what is available, use the entry's optional `configs` field, which holds per-member overrides. The model is served the family's tool, and any members you disabled through `configs` are removed from its schema.